**Q: We're setting up Claude Cowork to review our law firms' bills. What does Claude actually get from iManage versus NetDocuments?**

Each connector feeds the outside counsel review with data from the matter system. The iManage connector supplies matter files, budgets and invoice history, which lets the variance check (the comparison of spend against budget) run against the system of record. The NetDocuments connector supplies matter workspaces and billing detail, so Claude checks off-pattern entries against your company's billing guidelines and is not limited to a sample. In Claude Cowork you add a connector for each tool you want Claude to use, and permissions and access remain under your control.